Noor's worker crashes whenever a user submits a mistyped project path, and also for one repository whose project settings pick a model. The worker, written with Claude's TypeScript Agent SDK v0.3.282 or later, hands jobs to a `SpareProcess`, the alpha pre-started process returned by `prewarm()`.

Claude Code can refuse a claim, for example for a folder that doesn't exist or one whose project settings set `env`, `agent`, or `model`. After a refusal, the prompt that `claim()` already sent gets an error result whose text starts with `not_claimed`, and the returned query then throws. Wrapping the loop in a try block lets the worker continue:

```typescript
const q = spare.claim({ prompt, options: { cwd } });
spare.claimed.catch((err) => console.error("claimed rejected", err));
try {
  for await (const message of q) console.log(message);
} catch (err) {
  console.error("query threw", err);
}
```

A refused prompt hasn't run, so Noor then starts that session with `query()`.